**Claude for Government: one billing account per org, or can orgs share?**

Each organization has exactly one billing account, but one account can serve several organizations. In Claude for Government, a billing account is the pool of credits and seats that funds an organization. An organization can't draw from two accounts. Going the other way is fine: three organizations, for example, can all be linked to the same account and take their credits and seats from it.

A tenant administrator picks the account in the **Billing account** field when adding the organization. Changing an organization's account afterward requires contacting Anthropic.